Writing a cheat sheet for new hires, Elliot needs to say what to ask @Claude during an outage, after it, and when shifts change. The claude-tag-oncall plugin has a skill for each moment. While an incident is live, `incident-sitrep` gives a short situation report in the incident channel, invoked with "@Claude sitrep", "@Claude where are we?", "@Claude catch me up" or "@Claude write a customer-facing update". Once the incident is mitigated, `incident-postmortem` writes the summary in that same incident channel, invoked with "@Claude write up this incident" or "@Claude write the postmortem". At rotation change, `oncall-handoff` usually runs on a schedule, which someone asks @Claude to set, and it can be run by hand with "@Claude run the handoff". Elliot lists the three in that order.